**Q: We plan to build a permanent dashboard on `response.model_output` and `tool_input` from Claude Code traces. Those are standard span fields, right?**

No, they aren't part of the stable span schema. Claude Code emits the content-bearing attributes `new_context`, `system_reminders`, `system_prompt_preview`, `user_system_prompt`, `tool_input` and `response.model_output` only while detailed beta tracing is active. That mode needs `ENABLE_BETA_TRACING_DETAILED=1` and `BETA_TRACING_ENDPOINT`, plus organization allowlisting for interactive CLI sessions, and it is for debugging rather than production.

Each attribute also needs its own gating variable. For your two, `response.model_output` requires `OTEL_LOG_USER_PROMPTS` and `tool_input` requires `OTEL_LOG_TOOL_DETAILS`. Any value longer than the content limit, 60 KB by default, is truncated, so long responses won't arrive whole.